**Q: I switched renderers in Claude Code a while ago and forgot which one I'm on. Is there a quick visual way to tell? Also, does a huge conversation eat more memory?**

Watch the input box while Claude is working. In fullscreen rendering, a research-preview mode of the Claude Code CLI, the input box stays fixed at the bottom of the screen instead of moving as output streams in. An input that holds still during a response means fullscreen is active. You can also run `/tui` with no argument to print the active renderer.

As for memory, fullscreen rendering keeps only the currently visible messages in the render tree, so memory stays constant regardless of how long the conversation gets.